**What an audit event for server-managed settings contains**

An audit event for a change to Claude Code server-managed settings (the central configuration available to Claude for Teams and Claude for Enterprise customers) carries three kinds of information. It states the type of action performed, it identifies the account and the device that performed the action, and it includes references to the previous value and the new value.